A GitHub Codespaces user can stop a codespace, start it later, and still find Claude Code's token, settings, and session history in place, but a container rebuild wipes the `~/.claude` directory that holds them. Keeping that state through rebuilds in Codespaces takes the standard dev container configuration in `devcontainer.json`, which mounts a named volume on that directory and points the `CLAUDE_CONFIG_DIR` environment variable at the mount path.